"Same model, three different worlds: Japan, India, Australia" is a session of Code with Claude, the Anthropic event whose agenda covers talks and workshops on building with Claude. Anthropic's description of the session opens with its premise: "Claude is identical in Tokyo, Mumbai, and Melbourne, but what gets built with it looks completely different." The title names three countries, and the premise names one city in each of them.